**Job IDs in running and late results (async tools)**

A job ID, or whatever else identifies the work, belongs in the `content` of a running result: the `tool_result` with `status: "running"` on the Claude Messages API. That `content` should also state that the work is still running. Claude needs the ID when another of your tools accepts one, such as a tool that cancels the work. If several calls run at once, repeat the ID in each late result, which can help a model such as `claude-opus-5-6` match output to its call.

```json
{ "type": "tool_result", "tool_use_id": "toolu_07", "status": "running", "content": "The render is still running. Job ID: rnd_301." }
```